**Which parts of a Claude API request carry over to Google Cloud unchanged**

Code that builds a Claude API request body, handles a stream or parses a response needs no rewrite when traffic moves to Claude Models on Google Cloud (Anthropic managed). You also keep sending the `anthropic-version` header, and `anthropic-beta` where you use it, exactly as before. Large payloads deserve a check, though. A Messages or Token Counting request that fits the Claude API's size limit may exceed the lower request size limit that this offering sets for those two request types.